During a code review, a computer science student sees two separate pieces for one ability in her group's Claude project: a schema that defines `get_repos`, and a function that fetches repositories from GitHub. Her group wants a slimmer server, and she asks whether one piece has to stay behind when the other moves out.

With Model Context Protocol (MCP), neither piece stays. A tool such as `get_repos` consists of a schema and a function. Without MCP, the group's own server holds both. With MCP, both live in the MCP Server, the specialized interface that sits in front of an outside service such as GitHub. The group can remove its own `get_repos` schema and function and connect its server to a GitHub MCP Server, where that tool's schema and function are defined and the call to GitHub is made.